**Amazon Bedrock at Jamf**

Amazon Bedrock, a platform for building generative AI applications and agents at production scale, is where Jamf runs Claude as its API layer for embedded automation. Melissa Dunham, Jamf's Senior Director of Information Technology, explained the fit: "Bedrock fits naturally into our infrastructure and procurement frameworks: No new vendor relationships, no new procurement overhead, and it maps cleanly to our existing cloud security and compliance controls like SOC 2 and ISO-27001."